Plintify is a plugin for Claude, listed in the Claude marketplace on claude.com. Its subject is the craft of Italian construction documentation, which its listing, written in Italian, calls "Il mestiere della documentazione edile italiana per Claude". According to that listing, the documents Plintify produces come "con la veste dei documenti di chi li emette", meaning they carry the look and format of whoever issues them. The listing page offers an Add to Claude button.